Your Anthropic account team should hear from you first in three situations when you set up a platform for Enterprise Frontier Safeguards (EFS, beta) on Claude models on Google Cloud (Google managed):

1. You use domain-restricted sharing or VPC Service Controls.
2. The Google Cloud project you plan to link is used by another of your Anthropic organizations.
3. You want to use a regional endpoint. The EFS regions cover US multi-region, EU multi-region and Global endpoints.

A platform is a company that serves Claude to its own end customers.